**Tool call arguments: what differs on Claude Sonnet 5.6**

Tool call arguments are the input values that the model supplies when it calls a tool. Claude Sonnet 5.6 can escape them differently than Claude Sonnet 4, Claude Sonnet 4.5 or Claude Haiku 4.5 did, so a standard JSON parser is the right way to read them. Migrations from Claude Sonnet 4 have one more item: string values keep their trailing newlines, which means code that needs an exact match should be checked.